Claude for Android passes cancellation of a Pro, Max, or Ultra subscription to Google Play when the plan was bought through the Android app. Open the side menu, tap the gear (or your initials or photo) at the bottom, and tap "Billing". Then tap "Manage subscriptions" and follow the prompts in Google Play to cancel the plan.